To find official Zoom sample code for a given product, a developer using the partner-built Zoom plugin for Claude can look in one curated list. It sorts Zoom's own github.com/zoom repositories by product or SDK, with tables for the Zoom Apps SDK, Real-Time Media Streams (RTMS), Team Chat & Chatbots, the Cobrowse SDK, and Tooling & Utilities, among others. That list lives in Anthropic's `knowledge-work-plugins` repository on GitHub, inside the Zoom plugin, at `skills/general/references/community-repos.md`.